An Admin API key that has only the `read:plugins` scope gets a 404 when it names an organization other than its own on `GET /v1/organizations/plugins/{plugin_id}/versions/{version}`. The same holds for every key except a `read:org_audit` or `read:compliance_org_data` key created for all linked organizations of a parent. For these ordinary keys, their own organization's ID is the single permitted value of `organization_id`, the query parameter of Get Plugin Version in the Claude API's Plugins API for Claude Enterprise organizations.